AWS Support and the customer's AWS account team handle service issues for customers who use Claude via AWS AI Factories. Either one is a correct contact when the trouble concerns the service. The Anthropic account team has a different role for these customers: it is the contact for matters about the customer's agreement with Anthropic.